**Getting a Sentry triage report without Claude Code**

A copy of `TRIAGE_REPORT.md` arrives in `reports/<session_id>/` after a manual run with `uv run python run_now.py`, which also streams the Managed Agents session as it goes. Several steps come first. The user authenticates with `ant auth login` or with `ANTHROPIC_API_KEY` in `.env`, runs `uv sync`, and names the target:

```bash
./agents/setup.sh --org <org-slug> --project <project-slug>
```

Without those flags, the script asks for the values. Scheduling follows with `uv run python deploy.py`. This is the by-hand path through the Sentry triage quickstart in anthropics/claude-quickstarts.